New credentials are in place, and a bike-share company's log-analysis agent is about to take jobs from a self-hosted Claude Managed Agents server instead of Anthropic's hosted service. The developer worries that log searches containing `!` or tab characters will be altered by the shell.

The move includes a step for this. The process that polls for work must start with three variables set, which configure the shell behind the worker's `bash` tool so that it runs commands as the agent wrote them:

- **`histchars=`**, left empty, stops `!` from being treated as a history reference.
- **`HISTFILE=/dev/null`** means no history file is read or written.
- **`INPUTRC`** names a file that turns off completion, which would otherwise consume each tab.

```text
$include /etc/inputrc
set disable-completion on
```

That `INPUTRC` file belongs outside the working directory, because the agent's file tools could rewrite it there.